Stuck to a monitor at a community radio station is a note with a long dated string on it. The volunteer who maintains the station's playlist-report agent believes he has to paste that string into every terminal command and every script that talks to Anthropic's hosted agent service.

The string is `managed-agents-2026-04-01`, the beta header value for Claude Managed Agents. Because Managed Agents is in beta, each request to one of its endpoints must carry a beta header. His terminal work goes through the `ant` CLI and his scripts use the SDK, and both of them set that header automatically, so he has nothing to paste.

He would need the note only for raw HTTP requests, which send `anthropic-beta: managed-agents-2026-04-01` by hand unless the page for the feature being called gives other header instructions.